`desktopMcpServersListScope` is a managed setting for Claude Desktop. An organization can maintain two managed lists of MCP (Model Context Protocol) servers, `allowedMcpServers` and `deniedMcpServers`, and this key chooses where those lists apply to the MCP servers that users add to the desktop app. It requires Claude Desktop v6.28899.2 or later.